**We've been judging Claude prompt caching by stopwatch: if the second call from our Ruby app feels quicker, we call it a hit. Is there anything firmer?**

The response reports it directly. In the Anthropic Ruby SDK, the message returned by `client.messages.create` has a `usage` object, and two of its fields are the way to verify prompt caching:

```ruby
puts message.usage.cache_creation_input_tokens
puts message.usage.cache_read_input_tokens
```

The first counts input tokens that went into creating a cache entry, and the second counts input tokens read from the cache. Send a request that carries a marker such as `cache_control: { type: "ephemeral" }`, repeat it, and compare the two fields across the responses. The read field is the one that confirms a hit.